The cold-start interview of the privacy-legal plugin (anthropics/claude-for-legal) can be paused by saying "pause", "stop" or "let me come back to this". The skill then has Claude write a partial configuration to `~/.claude/plugins/config/claude-for-legal/privacy-legal/CLAUDE.md`, with this comment at the top:

```
<!-- SETUP PAUSED AT: [section name] — run /privacy-legal:cold-start-interview to resume -->
```

Unanswered fields get `[PENDING]` markers, which are distinct from `[PLACEHOLDER]`. When setup runs again and finds the paused config, Claude is told to offer a choice between resuming and starting over, and not to repeat questions that were already answered.